**What `multi_file_format=zip` requests**

`multi_file_format=zip`, set on the Compliance API endpoint Download Code Artifact Version Content, asks for a ZIP archive when an Artifact version cannot be returned as a single file, such as when it has more than one file. The archive carries an index named `files.json`. One exception applies: a version of a Claude Doc or a Claude Sheet (an Artifact whose `artifact_type` is `claude_docs` or `claude_sheets`) never comes back as a ZIP.

```
GET /v1/compliance/apps/code/artifacts/{artifact_id}/versions/{version_id}?multi_file_format=zip
```